A workspace spend limit on Claude Platform on AWS is a monthly limit that an admin sets for one workspace, and it triggers an email notice when it stops requests. The notice goes to that workspace's **Email recipients**, configured under **Workspace limits** in the Claude Console. If the workspace has no recipients, the organization's **Email recipients** receive it instead. In either case, the address used at AWS Marketplace sign-up is notified too.